A climate data engineer works with gridded output far bigger than anything a language model could hold in its context. Her home-made approach is to have tools exchange file paths as plain strings, and she suspects other people have invented their own conventions for the same thing.

Arrays and numerical datasets are in scope for the MCP Scientific Computing Interest Group, the Model Context Protocol (MCP) community group for scientific and engineering workflows. The group considers how to convey arrays, tensors, tabular data, and datasets that are too large for a model's context. It also looks at how such payloads are referenced and how they are passed to tools, which is the question her file-path convention answers informally. She can present the workaround as a use case in the #scientific-computing-ig channel on the MCP Contributors Discord.